**Will Find My Buyer in the Leadfeeder plugin dump every contact it has for a company?**

No, it returns a short selection. The `find-my-buyer` skill in the Leadfeeder plugin for Claude identifies the best 1–5 contacts to reach out to at a named company. Those contacts are ranked by Buyer Persona fit, meaning how well each person matches the type of buyer you are after, and by visit identification. The skill also adds a buying-committee coverage read, which shows which departments are covered. If you want to see contacts on file as part of broader company research, that is one element of a different skill, `visitor-company-brief`.